**I'm moving our Managed Agents code to v2 of Anthropic's Go SDK, and the helper I used to build a user interrupt event has simply disappeared. How do I build one now?**

Fill in the union's field yourself with a pointer to the empty struct:

```go
anthropic.BetaManagedAgentsEventParamsUnion{
	OfUserInterrupt: &anthropic.BetaManagedAgentsUserInterruptEventParams{},
}
```

Go SDK v2 (Claude API version 2026-10-21) turned required one-value type fields into constants. Four beta union constructors took that type as their only argument, so they were removed:

* `BetaManagedAgentsEventParamsOfUserInterrupt`
* `BetaManagedAgentsMultiagentRosterEntryParamsOfBetaManagedAgentsMultiagentSelfs`
* `BetaManagedAgentsCredentialNetworkingParamsOfUnrestricted`
* `BetaOutputBehaviorParamOfCreateNew`

The same technique replaces all four: pick the matching field of the union and point it at the empty struct for that variant.